An auction-house catalog writer renews its clients' tokens on a timer. Someone archived the workspace those tokens ran in, every renewal now returns `invalid_grant`, and the on-call engineer is about to select a replacement workspace while the timer keeps firing.

The timer has to stop at once. The product bills through Linked billing, the beta Claude API feature that charges customers' own Claude organizations, and the archived workspace was the OAuth app's default workspace, where requests with customer access tokens run. For a customer with a refresh token, a refresh has two outcomes after a premature archive:

* Before a new default workspace is chosen, it fails with `invalid_grant`.
* After one is chosen, it ends the customer's connection.

With refreshing halted, the engineer chooses the new default workspace on the **Client authentication** tab. Each customer who had a refresh token must then link again.